The ai-readiness skill in the private-equity plugin of Anthropic's financial-services GitHub repository follows a principle it calls "Off-the-shelf first." When Claude identifies AI opportunities at a private equity fund's portfolio companies, the skill tells it to favor tools that the company can buy and deploy. The stated reason concerns custom builds, which the skill describes as slow, expensive and fragile for companies without engineering depth.